**When the reviewer approves a number instead of a diff**

With feature flags, a team gains changes without deploys and accepts that the setting is managed through an API instead of code. Claude Managed Agents makes the same trade for system prompts, which are stored server-side as numbered versions. What reaches the reviewer is a config edit, such as moving production's pinned version from 1 to 2, and all runners pick it up once it lands. No production code is touched. That config edit is called promoting a version, and it assumes production callers pin an explicit version instead of passing the bare agent ID.